The web search tool and the web fetch tool split online access into two jobs on the Claude API. Web search lets Claude search the web, while web fetch lets it retrieve the content of a page. Both are server-side tools, which run on Anthropic's infrastructure and not in the developer's application. The developer includes the tool definitions in the request, and from that point Claude handles the queries, the fetching and the processing of results automatically.